A support agent at a meal-kit subscription service often has only a scrap of information about a caller, sometimes an email address and sometimes the name of the business the caller works for. She wants to know whether Claude has a way to reach the right account from either one. The Chargebee plugin for Claude, which connects Claude to live Chargebee customer data, lists four customer lookup tools:

```
customer_lookup-retrieve_customer_tool
customer_lookup-fetch_customers_via_email_tool
customer_lookup-fetch_customers_via_company_tool
customer_lookup-list_customers_tool
```

As the names indicate, the second fetches customers by email and the third by company, which matches her two starting points. The first is named for retrieving a customer and the last for listing customers. All four share the `customer_lookup-` prefix.